# What "the ERP" Means in Claude for Manufacturing

Claude for Manufacturing is a plugin in the anthropics/claude-plugins-official repository that supplies skills for plant work such as quoting make-to-order jobs, writing nonconformances and reporting the morning numbers. When one of those skills refers to "the ERP" (the plant's enterprise resource planning system), the phrase has a fixed meaning, set in the shared file `shared/erp-connectors.md`. It denotes whichever of two systems, Oracle NetSuite or Infor M3, is live for that plant. A plant runs one of the two, and the `### Systems` line in the plant's profile records which.

The two systems are not documented symmetrically. NetSuite was the first, so the skills use it as their worked example throughout. Everything that M3 does differently is gathered in `shared/erp-connectors.md`, which is to be read before any data is pulled from M3.

Whether a connector counts as live is decided by a practical test: its tools must exist in the current session, and they must return. For NetSuite, these are the NetSuite connector's tools. For Infor M3, they follow a naming pattern built from an M3 program and a transaction:

```
M3_<program>_<transaction>
M3_MNS150MI_GetUserData_CurrentUser
```

The name of the M3 server itself varies from one company to another, whereas the `M3_` tool names are the same everywhere.

Two other Infor products are explicitly set apart. Infor CloudSuite Industrial and Infor LN are different products from Infor M3, and the ERP connector does not cover them. They remain in the plugin's `custom-connector` registry.